A paralegal who has just taken over a colleague's trademark and patent tracking wants to know where the list of assets is kept and how far she can trust the dates in it. Her colleague used the `/ip-legal:portfolio` skill from the IP Counsel plugin (`ip-legal`) in Anthropic's claude-for-legal GitHub repository. That skill keeps its register, the record of assets and their deadlines, at `~/.claude/plugins/config/claude-for-legal/ip-legal/portfolio.yaml`.

The file's header answers her second question:

```yaml
# Disclaimer: computed deadlines are reference only — confirm with USPTO/WIPO/
# relevant registry or the IP management system of record before acting.
```

She can use the file to see what is coming, but before anyone files or pays she confirms the date with the USPTO, WIPO, the relevant registry or the IP management system of record. The skill warns that a docketed-but-wrong deadline creates false confidence.